**Can I still list plugins when the encryption key is down?**

*I assumed that if our customer-managed encryption key is unavailable, every Plugins API call in our Claude Enterprise org fails. So my inventory job should just skip its run, right?*

It doesn't have to skip. Reads and lists, such as `GET /v1/organizations/plugins`, normally still succeed while the key is unavailable. What changes is the content of the response: the five fields encrypted with the key are returned as `null`. Those are `display_name`, `description`, `manifest_version`, `release_notes`, and `components`. Every other field arrives as usual, so the job can keep collecting whatever doesn't depend on those five. "Normally" matters here, because a read or list can also return `503` during this period.